**Q: Security review question: how far into our network could a custom tool get when the self-hosted worker for Claude Managed Agents executes it?**

Exactly as far as the sandbox can. A custom tool is code of yours that runs when the agent emits `agent.custom_tool_use`. When a self-hosted sandbox worker serves it, that code runs inside your sandbox. It can therefore use the internal services, the credentials and the network egress that you configured for the sandbox, and nothing more.

This works in both directions. An order lookup tool can call your internal fulfillment system if the sandbox can reach that system, and it cannot call a service that the sandbox has no route or credentials for. The sandbox's configuration is the thing to review. Claude Managed Agents is in beta.